Lean core documentation, detailed references, working examples and utility scripts are the four kinds of material that Anthropic's README names for the seven skills of its Claude Code plugin development toolkit. The core text is kept lean, and the detailed material sits in the references. This arrangement is called progressive disclosure, and it applies to each skill in plugin-dev, the Plugin Development Toolkit in the `claude-plugins-official` repository.